In a Claude Desktop on 3P Code session over SSH to a Linux or macOS host, Claude's `aws` commands use the same AWS profile that the session signs in with. For that reason the profile should be limited to inference access. It is the host's own profile, so it must be set up for every user on every host they connect to. Its name has to match the value of `inferenceBedrockProfile`, the managed-configuration key labeled "AWS profile name". A host's launcher takes the lead only where `claudeCodeProcessWrapperEnabled` is turned on.